The SS&C Black Diamond connector is one of the new connectors in Anthropic's Claude for Financial Advisors, a suite of connectors and workflow skills for advisory work. It brings four kinds of data into Claude: portfolio, performance, holdings and rebalancing. With that data available, advisors can review their book, spot clients who are out of tolerance and surface tax loss harvesting opportunities. They can also generate client reports, tasks and rebalance sessions, which happens with the advisor's approval.